To produce a complete campaign sourcebook, a tabletop role-playing tool calls Claude Opus 4.8 twice and glues the halves together. The seam shows, and the developer would prefer one response of about 200K tokens. Nobody is waiting at a screen for it.

The split exists because Claude Opus 4.8 returns at most 128K output tokens on the synchronous Messages API. A higher ceiling is available, in beta, on the Message Batches API. Submitting the job there with this beta header raises the limit to 300K output tokens:

```
output-300k-2026-03-24
```

Both parts are needed: the request goes through the Message Batches API, and it carries the header. Synchronous calls to `claude-opus-4-8` keep the 128K limit. Batch requests also cost 50% less on input and output, which suits a long sourcebook.